**Hostname case and the egress gateway**

The egress gateway in self-hosted Claude Managed Agents 0.20.0 can refuse requests from sandbox code when hostnames aren't written in lowercase. If code in your sandboxes uses the gateway, review its hostnames as part of the upgrade and lowercase them:

```
api.example.com
```

A form such as `API.Example.com` risks refusal.